The k12-check-for-understanding skill, in Anthropic's anthropics/k12-teacher-skills repository, gives a worked failure of Gate B, its check that each distractor is reachable. A table has totals 45, 70, 95, 120, so the first differences are 25, 25, 25, a constant. The distractor "the total paid does not increase by the same amount every time" is false about that table, and a student applying the additive test sees constant differences and chooses something else. The skill's point is that writing the differences down surfaces this, while "reading the distractor and nodding does not."